**Installing a plugin after its branch or tag was deleted**

A deleted upstream branch or tag does not always break installation of a Claude Code marketplace plugin. On GitHub, GitLab, Bitbucket, and most other git hosts, the install still works if the entry pins a commit that remains reachable from the repository. AWS CodeCommit and other servers that cannot fetch commits by SHA are the exception: there the branch or tag has to exist, with the pinned commit reachable from it. This behavior applies when the plugin source sets `sha` alongside `ref`.